Hannah is stuck on a question while building a reading-list app. She defined a tool called `print_summary` so that Claude would return fixed fields, and she has started writing a Python function with the same name, unsure what it is supposed to do.

She can delete it. In the April 2024 Claude Cookbook recipe on JSON extraction with tool use, which runs `claude-haiku-5-5` through the Anthropic Python SDK, nothing implements the tool. The values that Claude supplies when calling it are the result. The code walks through `response.content`, finds the block whose type is `tool_use` and whose name matches, and keeps its `input`:

```python
json_summary = None
for content in response.content:
    if content.type == "tool_use" and content.name == "print_summary":
        json_summary = content.input
        break
```

The `response` object comes from `client.messages.create`. After a match, `json_summary` holds the structured data that Hannah's app needs.